Validation on the Message Batches API is asynchronous. Each request in a batch has a `params` object containing its Messages API parameters, and any validation errors in that object are returned once processing of the entire batch has ended. Successfully creating a batch therefore does not confirm that its requests are well formed. The recommended check is to try the request shape against the Claude Messages API before submitting it in a batch.